Someone new to the Claude API who needs an API key and a first working request can begin with the first lessons of a Claude Academy course. The same group of lessons then covers conversations with multiple turns, system prompts, temperature, streaming of responses and structured data. These topics make up the section called "Accessing Claude with the API" in the course "Building with the Claude API".